**Prompt text appearing in an observability stack**

A platform team routing Claude telemetry into its observability stack may see members' prompts arrive alongside usage and performance data without anyone having opted in. Where company policy calls for removing that text, the place to filter it is the collector. The likely origin is Claude Cowork, whose OpenTelemetry export carries prompt content as its default behavior, unlike Claude Code, where the engineering team has to turn prompt logging on.